The claude-api skill, part of the Document Skills plugin in the Claude marketplace, is a reference for the Claude API and the Anthropic SDK. Its listing names the topics it covers: model IDs, pricing, parameters, streaming, tool use, MCP, agents, caching, token counting and model migration. The description also contains a trigger for Claude, which begins "read BEFORE opening the target file".